A solo founder wants Claude Code never to use its deepest, most token-hungry reasoning, while staying free to pick lighter reasoning for quick edits. Claude Code calls this depth the effort level: lower levels are faster and cheaper, and higher ones reason more deeply. The `maxEffortLevel` setting puts a ceiling on it and leaves the levels below available:

```json
{
  "maxEffortLevel": "high"
}
```

Here `low`, `medium` and `high` remain usable. The key accepts `"low"`, `"medium"`, `"high"`, `"xhigh"` or `"max"`, and `"max"` means no cap at all. By default it is unset, so nothing is capped. It requires Claude Code v2.1.267 or later. Since the cap is applied on the client, some requests can still run above it.